An unfinished tool call should neither be executed nor replayed. When a Claude API client streams a call to a strict tool, the block for that call may remain open, holding truncated input. The client leaves such an open block out of its following request. The signal that running the strict tool is appropriate is the stop reason of the response, which must be `tool_use`.